**Q: Background checks are inflating my Claude Code request and active-user counts. How do I filter them out?**

Filter on the `query_source` attribute of your OpenTelemetry events. Drop any event whose value is one of these:

* `"model_validation"`, for model validation checks
* `"quota_check"`, for quota checks
* `"verify_api_key"`, for API key checks

From v2.1.349, Claude Code logs these background requests as `api_request` events. Earlier versions sent them without logging them, which is why they can appear in your counts after an upgrade. This filter removes those three kinds of check. Cancelled or failed responses, also logged from that version, are marked with `request_status`.